**Can two URL paths go to two different servers through one tunnel hostname?**

No: `/a` and `/b?x=1` on the same hostname reach the same upstream MCP server, which receives each path and query string unchanged. Separate servers need separate hostnames or subdomains. This follows from route matching in the proxy of MCP tunnels on Claude Platform (research preview), which looks only at the hostname. It tries an exact match against the `routes` keys first, and after that removes the base domain held in `tunnel_domain` and matches the remaining subdomain.